Before her team wires Claude Mythos 5.1 into a malware-analysis sandbox, an engineering lead asks two things: how was this model tested for safety, and what did Anthropic decide about putting it into use? The developer she asks has a spec table showing a 1M-token context window and 128K maximum output, which answers neither question.

The system card is the document to read. For Claude Fable 5.1 and Claude Mythos 5.1 it holds two kinds of content: the safety evaluations of the models, which address her first question, and the deployment decisions made about them, which address her second. It lives at https://www.anthropic.com/claude-fable-5-1-mythos-5-1-system-card.

Her organization also needs to be verified before using the model. Claude Mythos 5.1 is limited to organizations verified through Anthropic's verification programs, such as the Cyber Verification Program.